**Deprecated `id` in delete responses (Anthropic Java SDK)**

`id`, the generic identifier field in delete responses, was deprecated in stages by the Anthropic Java SDK in favor of ID fields named after the resource. Version 3.22.0 (2026-12-14) added `skill_id`, `message_batch_id`, `telemetry_destination_id` and similar fields. Version 3.25.0 (2026-12-18) did the same for Claude Tag delete responses, and version 3.26.0 (2026-12-21) extended it to more delete responses.